`anthropic_beta_skill` is a resource in the Anthropic Terraform provider, whose code lives in the GitHub repository anthropics/terraform-provider-anthropic. The resource manages a Claude skill, meaning a directory of files that has a `SKILL.md` file at its root. It is the beta version of the provider's `anthropic_skill` resource. A declaration begins with the resource type and a local name:

```terraform
resource "anthropic_beta_skill" "example_beta_skill" {
  display_name = "House SQL style"

  file {
    path    = "sql-style/SKILL.md"
    content = <<-EOT
      ---
      name: sql-style
      description: Write SQL that follows the team's house style.
      ---

      Lowercase keywords, one clause per line, CTEs over nested subqueries.
    EOT
  }
}
```